An invoice-capture tool turns supplier bills into fixed-shape JSON records and shows a live panel with summaries of the model's reasoning. After an upgrade, the developer sees two surprises: a few responses stop before a record is finished, and the reasoning panel stays blank and then fills all at once.

Both match changes in Claude Opus 5.6 and Claude Sonnet 5.6. On these models, structured outputs and strict tools can stop with `schema_enforcement_failed`. The tool should look for that value and treat such a response as a failed extraction instead of saving it as a record.

The panel relies on the thinking setting `display: "summarized"`, which returns summaries of the thinking. On Claude Opus 5.6 and Claude Sonnet 5.6, that text arrives only when the thinking block ends. A waiting indicator suits the panel until the summary lands.